# Questions and answers: Access Transparency for platforms offering EFS

These rules are for platforms that offer Enterprise Frontier Safeguards (EFS) to customers on Claude Platform, Claude Platform on AWS, and Claude Models on Google Cloud (Anthropic managed). Where they differ from the general Access Transparency rules, these take precedence.

**What is Access Transparency?**
It is a Compliance API record of access to your data by Anthropic personnel.

**Can it be switched off again?**
No. It turns on permanently, one workspace at a time, in the organization that carries your customers' traffic.

**Which actions turn it on?**
Turning on EFS does, and so does turning off Anthropic Human Review, for new and existing workspaces alike. Attaching a bucket or a customer-managed key also turns it on, though Anthropic can refuse either attachment while Human Review is on.

**I registered a bucket. Is it on now?**
Registration alone doesn't trigger it.

**Does one workspace's trigger cover the others?**
Only the triggered workspace is covered. The rest produce no records unless Access Transparency is already on for your whole organization.

**How soon do records begin?**
Recording starts up to 2 hours after Access Transparency turns on, and access during that window might go unrecorded.

**Does a new workspace skip the wait?**
It doesn't. A workspace created with EFS on has Access Transparency on before its first request arrives, but the start of recording can still lag by up to 2 hours.